"Claude Cowork in an Hour: Where do I start?" is an Anthropic webinar aimed at anyone who has access to Claude Cowork and isn't sure what to do with it yet. Anthropic names three example groups in that audience: individual contributors, team leads, and people rolling Claude Cowork out to their department. The listing describes the intended viewer as past the question "what is this" and stuck on the question "what now."